The decision notice is the message Anthropic sends to a person who filed a copyright report about a Claude user. Besides conveying the decision, it explains the review options available to that filer if they disagree with the outcome. These options are for the person who made the report; users whose content or account was acted on instead receive instructions for an appeal or, where available, a counter-notification.